**Locating a marketplace's files on disk**

Where a Claude Code plugin marketplace lives on your machine depends on how you added it. One that came from a local `file` or `directory` source stays where you keep it: Claude Code makes no copy, and the `installLocation` field in `known_marketplaces.json` is the path you supplied. One that came from a URL, GitHub, or a different Git host is downloaded or cloned. That copy goes under the plugins root (by default `~/.claude/plugins`), in `marketplaces/<name>/`.